**Q: How do I see which version of the Anthropic Python SDK is actually installed?**

Run this inside the project's environment:

```bash
python -c "import anthropic; print(anthropic.__version__)"
```

It imports the `anthropic` package and prints its version string. That is the installed version, which is a separate thing from the requirement declared in a manifest such as `pyproject.toml` or `requirements*.txt`. Before an upgrade from 0.x to 1.x, read both. If the project turns out to be on 1.x already, you can skip the dependency bump and go straight to cleaning up call sites.